A learning and development lead at a university's administrative office expects that staff will try Claude Enterprise once out of curiosity, then drift away or send basic questions to the helpdesk. He wants to prevent both.

A structured training program addresses this: it moves users past initial curiosity into productive, habitual use and reduces the support burden on IT and on champions, the early adopters who help their teams. In the Claude Enterprise administrator guide, the first component is All-Staff 101 Sessions. These are workshops of 30–60 minutes that cover navigating the interface, writing effective prompts, and using core features like Projects (which organize conversations by topic, client or workflow) and Artifacts (documents, code, analyses and visualizations built within conversations).

He runs the sessions at launch and repeats them for each new hire cohort.